**Deciding when Claude Code users change models**

An organization may want to choose the moment its developers switch to a newer Claude model. On Microsoft Foundry, Claude Platform on AWS, Amazon Bedrock, and Google Cloud's Agent Platform, Claude Code gives that control through pinning, which fixes the specific model versions in use. Pinning is the recommended practice for these cloud deployments, and it is done with `ANTHROPIC_DEFAULT_HAIKU_MODEL`, `ANTHROPIC_DEFAULT_SONNET_MODEL`, `ANTHROPIC_DEFAULT_OPUS_MODEL`, and `ANTHROPIC_DEFAULT_FABLE_MODEL`.